An instruction to skip deliberation and reply directly does not work on every Claude model. In Anthropic's testing, Claude Fable 5.2 kept thinking despite such an instruction whenever effort was `medium` or higher. A developer who wants less thinking from that model should leave the think-less prompt out and use the Claude API's `effort` parameter, choosing a lower level.